The content limit, 60 KB by default, applies to each attribute of the `tool.output` span event in Claude Code's OpenTelemetry traces (beta), the event enabled by `OTEL_LOG_TOOL_CONTENT=1`. An attribute cut at that limit is accompanied by two more attributes, `<attribute>_truncated` and `<attribute>_original_length`. To learn which tool produced the event, read `tool_name` on the parent `claude_code.tool` span.